The summary table of the Zoom plugin's Linux Video SDK raw data guide rates the four rendering frameworks that a Linux app can use. Qt integration is "Recommended", GTK integration is "Supported", SDL2 is listed as "Best performance", and OpenGL as "Maximum performance". A further row covers virtual devices, such as a virtual camera or virtual mic, which it describes as "For custom media injection".